Where should an Agent Skill for incident response go when an enterprise groups its Skills by role? It sits with code review and deployment workflows in the engineering bundle. A proposal generation Skill goes elsewhere, alongside CRM operations and pipeline reporting, in the bundle for the sales team. A data validation Skill joins report generation and audit preparation in the finance bundle. All three groupings are examples of role-based bundles, which keep each user's active Skill set focused on that user's job.